**Finding the member a spend limit applies to**

To identify the member that a spend limit applies to, an effective spend limit row in Anthropic's Terraform provider offers that member's tagged ID as a read-only string. The string is named `user_id`, and it is the only attribute of the `user` variant. That variant exists under a row's `scope` block and again under its `source` block, within the `items` list of the `anthropic_beta_effective_spend_limits` data source.

```text
items.source.user
  user_id (String)

items.scope.user
  user_id (String)
```